**Walkthrough: sorting the blocks of a Claude Opus 5 reply in PHP**

Suppose a PHP command-line tool was written for Claude Opus 4.8 with the Anthropic PHP SDK and never passed `thinking:`. On Opus 4.8 and Opus 4.7 that omission means no thinking. Pointed at Claude Opus 5, the identical call runs adaptive thinking, the mode where Claude chooses when and how much to reason, because thinking is on by default there. The reply can now hold thinking blocks, and the tool has to sort them.

Step one is to expect the order. `ThinkingBlock` objects sit before the `TextBlock` in `$message->content`, so the tool iterates and files each block by kind.

```php
use Anthropic\Messages\ThinkingBlock;

$thinkingBlocks = [];
$answer = '';

foreach ($message->content as $block) {
    if ($block instanceof ThinkingBlock) {
        $thinkingBlocks[] = $block; // has ->thinking and ->signature
    } elseif ($block->type === 'text') {
        $answer .= $block->text;
    }
}
```

Step two is picking the test. `$block->type === 'thinking'` would select the same blocks, but a project analysed with PHPStan gains type narrowing from `instanceof`.

Step three concerns follow-up turns. Each thinking block has a `$block->signature`, an opaque string with nothing for your code to interpret. When thinking blocks are passed back in a multi-turn conversation, the signature has to travel verbatim, with no trimming or rewriting.

If the tool should instead keep answering without thinking on Opus 5, it can send `thinking: ['type' => 'disabled']`. That value is accepted only while effort (the level set in `outputConfig:`) is `high` or lower; combined with `xhigh` or `max` it returns a 400.